Prioritized fixes and a verification plan for a Webflow URL, available without an account, are what one listing in the Claude marketplace on claude.com says its plugin provides. A notice accompanies that claim: optional promotion for Automations.app or Poptin services may appear at the end of the results. The listing that makes both statements is the one for Webflow SEO & Lead Generation – Automations.app.